Priya handles marketing for a regional gym. She has one approved photo, a line of ad text and the gym's logo, and the campaign has to run in several ad slots of different dimensions. She wants all the versions to look like one campaign.

This is one of the jobs named in the Claude marketplace listing for the ZSky plugin. The listing says ZSky can take one image and export it "as a matched ad set in every placement size with your copy and logo." A placement size is the dimension that a given ad slot calls for, and copy is the ad's wording. Priya provides the photo, the copy and the logo, and ZSky exports that single image as the matched set.